You can refresh the material behind a workspace's encryption key and leave every Claude Console setting as it is. This works because the key attached to the workspace stays the same key; swapping in a different key isn't allowed on an existing workspace. The supported operation is key material rotation within a customer-managed key (CMEK), held in AWS KMS, Google Cloud KMS, or Azure Key Vault. Enterprise Frontier Safeguards, one way to access CMEK, is in beta.